An office manager at a property firm sees a cluster of cloud Cowork sessions every Monday and asks IT which recurring job produces them.

The Compliance API's `GET /v1/compliance/apps/sessions/remote` lists remote sessions, the Cowork sessions that run in Anthropic-managed cloud environments. Each entry has a `scheduled_task_id`, the ID of the scheduled task whose run started that session. These IDs are prefixed `trig_`, and grouping the Monday sessions by this field shows which tasks are behind them.

Two cautions apply to the grouping. The task may no longer exist, so an ID can point to something that is gone. And the field is null when no task is recorded, even if a task started the session or ran in it. IT should label null rows "no task recorded" and not assume that a person started them.